Getting from Reddit Ads evidence to an ordered set of actions is a task that the Reddit Ads Optimizer – Automations.app plugin for Claude assigns to one particular skill. According to the plugin's Claude marketplace listing, the resulting action plan is prioritized and human-reviewed. That skill is named reddit-ads-action-plan, and it belongs to the plugin's set of read-only skills.